The `session-viewer-build` meta tag inside `viewer.html.gz` shows which build of the Console session viewer is vendored in the `ant` CLI's repository, anthropics/anthropic-cli. The file lives in `internal/sessions/web/viewer/` and is stored gzipped, so the command for reading the tag decompresses it first and then filters for the tag:

```sh
gunzip -c viewer.html.gz | grep -o '<meta name="session-viewer-build"[^>]*>'
```